**Can I just replay the exact same HTTP request after the Claude revoke endpoint answers 503?**

Not byte for byte. Keep the same parameters, but get a new client assertion, the short-lived JWT from your identity provider, and retry with backoff.

In Claude Platform OAuth (beta), a `503` from the revocation endpoint means the request didn't finish. It isn't rolled back: anything it ended stays ended, and the retry finishes the rest. The retry's `revoked_connection_ids` list leaves out connections that the earlier request already ended, so don't read that list as the full set.

Timing depends on the parameter. With `connection_id`, retry at any time. With `user_profile_id`, retry within a day.